A tutor wants a 12-second vertical clip in which a photo of himself speaks one line about exam prep. The script is short, yet the QuickDesign CLI skill (the `quickdesign` plugin in claude-plugins-community) still uses Seedance 2.0 R2V, reference-to-video, rather than I2V, image-to-video, for a spoken script of 15 seconds or less.

```bash
quickdesign video generate \
  --provider seedance \
  --reference-image ~/path/to/source.png \
  --aspect-ratio 9:16 --duration 12 --resolution 1080p \
  -o ~/output.mp4 --wait \
  -p '@Image1 in the same setting. <action>. He/She says: "..." No music score. No subtitles or on-screen text. Vertical 9:16 format.'
```

The prompt skeleton names `@Image1`, the label for the reference photo, then the action and the quoted speech, and adds "No music score. No subtitles or on-screen text." Staying on R2V keeps reference labels, multiple reference images and `--reference-audio` available if the tutor's clip later grows.